**What can be edited on a `wag` credential**

A `wag` credential, used for workload authorization grants (beta) in Claude Managed Agents, accepts updates to `display_name` and `metadata`. The fields in its `auth` object can't be updated. To change one of them, record the credential's current values, archive or delete the credential, and create a new one. The recording step comes first because an archived `wag` credential has no value for `scope`, `aud_tenant` or `issuer`.